**Q: Our CLAUDE.md has instructions that read more like general principles than steps. How would the claude-md-improver skill treat that?**

That falls under Actionability, a 15-point criterion in the rubric of the claude-md-improver skill from the CLAUDE.md Management plugin (anthropics/claude-plugins-official). The criterion asks whether instructions are executable. For all 15 points, commands can be copy-pasted, steps are concrete and paths are real.

Where your file lands depends on how much of it is vague. Mostly actionable content scores 10, a file with some vague instructions scores 5, and vague or theoretical content scores 0. Replacing the abstract lines with concrete steps, real paths and commands that can be pasted addresses the three conditions for full marks.